**How do I read back the Claude Code settings assigned to one group in my organization?**

*We give different groups different Claude Code managed settings. Is there an API call that shows what one particular group has?*

Yes. The Claude API has an endpoint called Get RBAC Group Claude Code Managed Settings, which retrieves the managed settings of a single RBAC Group:

```
GET /v1/organizations/claude_code/managed_settings/rbac_groups/{rbac_group_id}
```

Put the group's ID in place of `{rbac_group_id}`. The endpoint belongs to the Claude Code Managed Settings API, which is in beta and open only to Claude Enterprise organizations. Each request needs the header `anthropic-beta: ce-claude-code-managed-settings-2026-10-06`. If the header is missing, or your organization is not enabled for the beta, the response is `404`.